**A trivia game with stale answers**

A pub-quiz app generates a weekly "current events" round by asking Claude Sonnet 5 for questions. Players complain that nothing from recent months ever appears, and the developer suspects a prompt bug.

The explanation lies in two dates. Claude Sonnet 5 has a reliable knowledge cutoff of January 2026, and its training data cutoff is January 2026 as well. The reliable knowledge cutoff marks the date through which a model's knowledge is most extensive and reliable. The model's release on June 30, 2026 doesn't extend that, so events after January 2026 shouldn't be expected from its memory.

The developer can paste the week's news into the request, where the 1M-token context window leaves ample room. Claude Sonnet 5.6, the current Sonnet model, has a later reliable knowledge cutoff of October 2026.